**Glossary of availability labels for Claude on Agent Platform**

Several Claude models on Claude Models on Google Cloud (Google managed) come with a label that qualifies their availability. The entries below tie each label to the models and IDs it covers.

**Limited availability.** All three numbered Claude Mythos models carry this label. Claude Mythos 5.2 is `claude-mythos-5-2`, Claude Mythos 5.1 is `claude-mythos-5-1`, and Claude Mythos 5 is `claude-mythos-5`. The Claude Fable models with matching version numbers have no such label: `claude-fable-5-2`, `claude-fable-5-1` and `claude-fable-5`.

**Research preview.** This describes Claude Mythos Preview. Claude Models on Google Cloud (Google managed) offers it to invited customers, and Project Glasswing (https://anthropic.com/glasswing) has more information.

**Deprecated.** Four models are in this state, and each ID ends in `@` plus a date:

- Claude Opus 4.5: `claude-opus-4-5@20251101`
- Claude Opus 4.1: `claude-opus-4-1@20250805`
- Claude Opus 4: `claude-opus-4@20250514`
- Claude Sonnet 4: `claude-sonnet-4@20250514`

Claude Haiku 4.5 (`claude-haiku-4-5@20251001`) has the same style of suffix without being marked deprecated.

**Offered in a region.** No label in the list of IDs expresses this, yet it applies to labeled and unlabeled models equally. The set of Claude models differs from one region to another, so a valid ID doesn't prove that a given region has the model. Two places answer the question for a specific region: a search for "Claude" in Google Cloud's Model Garden, and Google Cloud's "Anthropic Claude models on Agent Platform" page.